**Two services that serialize the same history differently**

One service writes compact JSON with sorted keys, and another pretty-prints it with keys in insertion order. Both send the same conversation, thinking blocks included, to Claude Opus 5.5 on the Claude API. The request text differs, yet the thinking stays valid. What the API compares is the parsed JSON, never its text. This comparison is the prefix check, which models with preserved thinking run on `system`, `tools`, and the messages before each thinking block. It would fail only if one service altered that content or broke the run of thinking blocks.